**Q: I'm new to the Common Room plugin. With the roi-attribution skill, what can I get exact numbers for, and can it tell me which accounts one rep's work turned into opportunities?**

Outcome counts and amounts can be answered exactly. That covers won and created opportunities, broken down by month, type or stage.

Your second question matches what the skill calls Path A, one of its labelled routes for attribution questions. Path A starts from a limited slice of rep actions, which can be one rep, one segment or one month, and shows which accounts opened opportunities. The result is account-level attribution, so the answer is expressed in accounts.